**Anry in the Claude marketplace: a briefing**

Anry is a plugin listed in the Claude marketplace and made by Flowganise Pty Ltd. It links Claude to two things that a user runs: a website and the ads for it. With that link in place, the listing says, Claude can tell the user where customers are being lost, what each of those leaks costs and what ought to change, and it draws these answers from what actually happened.

The listing names a second area of coverage as well. Beyond the site and the ads, Anry deals with what AI assistants answer about a business and with how that business is found on Google. For this, the plugin brings the playbooks that Anry's own analysts reason from.

On the question of who stands behind it, the marketplace page gives Anry the developer tier Verified. In the Claude marketplace, Verified plugins come from developers whose identity Anthropic has verified, so the label concerns the identity of Flowganise Pty Ltd as the maker.

The page also lists what is included, and there are two items. One is a connector called Anry, which connects to mcp.anry.io. The other is a component named anry-bootstrap. The listing offers an "Add to Claude" link, which opens in a new tab.